**Four misconceptions about cutting Claude API costs**

**"A stronger model is always the more expensive choice."** Cost depends on the pairing of model and effort level, and a stronger model at lower effort can be the cheaper pairing. An app with an eval (a test that scores output quality) can detect when this is the case. That ability is the reason an eval-driven cost search examines model and effort early and does not save the model for the end.

**"Cost went up after we switched, so the new model or effort level is wasteful."** It may be the prompt cache. Caching fails mostly through silent invalidation, and a lever change can turn a healthy cache into a cost regression that passes for model behavior. The cache has to be ruled out before the configuration is judged.

**"A first-party product keeps its cache through this change, so our integration will too."** First-party product surfaces are served by a different path than API customers are, and their reports about keeping the cache do not carry over. The way to settle such a claim is a probe made from the API side.

**"The benchmark number tells us what we will save."** Figures quoted for these searches come from measured behavior on representative benchmark evals, apart from those noted as practitioner reports. They help a team anticipate the shape of its results. The app's own eval is where the number has to be measured again, in every case.